For an item meant for someone else, the `search-discovery` skill in Anthropic's `anthropics/commerce-agents` repository gives the shopping agent three places to find the recipient's age, interests and the budget: the request, the profile the agent was given, or a recall result about this recipient. A fact saved about a different person does not transfer. When none of the three says who the recipient is, the agent either asks the one question or shows a varied set and says that the recipient's tastes are unknown.